The `weather` skill provides opt-in standing status in Anthropic's On-Call Kit. Its routine, a standing task Claude runs in the Slack channel, writes a report every cycle to one linkable page and posts to the channel only on event gates. The report is always diffed against the last post the channel actually received, never against a report nobody saw. Separately, anyone can ask for status on demand, for example "safe to merge?", and get an answer drawn from the open incident records and the health signals in `ONCALL.md`.